The "We Are / We Are Not" table is the anchor of brand voice in the brand-voice-enforcement skill of Tribe AI's Brand Voice plugin for Claude Cowork. It defines a brand's personality through paired attributes. Each pair sets what the brand is next to the boundary that the brand should never cross, so every trait comes with a limit attached.